An onboarding script for new hires at a legal drafting startup says to "enable every protective setting" in fresh Claude organizations, on the theory that anything unneeded can be flipped back later. A new admin is about to follow it for the organization where employees use Claude.

One setting on Claude Platform breaks that theory. The startup serves Claude to law firms and wants Enterprise Frontier Safeguards (EFS), currently in beta, for this staff organization, called its internal organization. HIPAA readiness has to stay off there. After HIPAA readiness is turned on, it can't be turned off, and an organization with it on can't get EFS.

The admin should therefore leave HIPAA readiness untouched and amend the script with an explicit exception for any internal organization that is meant to get EFS.